A Slack thread that began before an admin added a Google Cloud connection in Claude Tag may need a nudge, whereas threads started afterward get the connection automatically. In the older thread, the first step is asking Claude to use Google Cloud. Should that fail, Claude needs a fresh session that carries the organization's current configuration, and the way to get one is to send this in the same thread:

```text
@Claude !restart
```